`custom_rules` is the block of `portfolio.yaml` for jurisdictions that the `/ip-legal:portfolio` skill, in Anthropic's claude-for-legal repository, does not have built in. When an asset's jurisdiction rules are unknown during initialisation, the skill tells Claude to add a stub under `custom_rules`, flag the asset as agent-managed, and leave a TODO to confirm with the foreign associate. The flag on the asset reads:

```yaml
    agent_managed: true
```